Holding one consistent story across a thirty-page legal document is, in the view of EvenUp engineer Emre Yamangil, the real test of a model; producing a single good paragraph is something he said other models can also do. That need for consistency, together with long-context performance, is why EvenUp chose Claude for its personal injury platform and gave the deepest reasoning to Claude Opus 4.8.